Only one thing changes between runs when a founder improves an agent on Claude Managed Agents with Anthropic's guided skill. The kind of change matters: a rubric edit costs nothing, but touching the system prompt or a tool produces agent v2. The choice is made through AskUserQuestion, after the outputs and the grader's verdict have been checked against the rubric and also against the known-good answer for the first test case, eval case 1. A fresh kickoff follows. This loop is the grade-and-iterate step of the launch-your-agent Claude Code skill.